Before approving a prompt cleanup, a skeptical engineering manager asks how anyone separated the effect of a new model from the effect of better instructions. Anthropic's article "Reducing cost and improving performance with Claude Platform" describes such a test: a migration from Opus 4.8 to Opus 5.5 on a customer support benchmark. Anthropic started from a clean prompt and planted one anti-pattern at a time: a retired thinking setting, a pair of contradictory refund rules, a manual scratchpad, "verify twice", "be maximally thorough", and a mandatory six-step procedure. That gave six legacy prompts. Each ran on Opus 4.8, on Opus 5.5 with only the model ID changed, and on Opus 5.5 after `/claude-api prompt-audit`, Claude Code's anti-pattern check, was run once per prompt. Anthropic reported that the migration reduced cost by around 18% and the audit by an additional 9%.